**Q: All my research notes already live in one directory on my laptop. How do I get Claude Cowork to build a project around them?**

Choose "Use an existing folder" when you create the project (Projects in the left navigation panel, then "+" or "New"). The folder you select becomes context for the new Cowork project. You can then name the project, choose where on your computer to save it, write instructions, and attach any extra files. Click "Create" to start using it.

Your plan affects where the project ends up. On Team and Enterprise plans without Chat and Cowork unified, which combines chat and Cowork, a project created this way stays on that computer and isn't saved to your Claude account.